A backend developer at a logistics firm, Tomás, finds that a single explanation of a protocol feature rarely sticks for him. He prefers to meet an idea once and then go through it a second time, and he needs to learn several features of the Model Context Protocol (MCP) before his next sprint.

The "Core MCP features" part of the Claude Academy course "Model Context Protocol: Advanced Topics" is laid out in pairs. It covers three topics, and each one gets a lesson and then a walkthrough lesson directly after it:

1. "Sampling", then "Sampling walkthrough"
2. "Log and progress notifications", then "Notifications walkthrough"
3. "Roots", then "Roots walkthrough"

That makes six lessons, and they open the 11-lesson course. Tomás can take one pair per sitting, starting with "Sampling" and finishing with "Roots walkthrough".